**`--ax-screen-reader`**

`--ax-screen-reader` is a flag for the `claude` command that turns on Claude Code's screen reader mode for one session. In that mode the CLI shows plain, sequential text with added labels and cues and no visual embellishments. The flag depends on having Claude Code version 2.1.181 or later.

```
claude --ax-screen-reader
```